`bid_decision_by`, `bid_decision_at` and `bid_decision_basis` are intake form fields in the claude-for-manufacturing plugin that become required once `bid_decision_state` is no longer `draft`. They record the estimator, the time (a timestamp with zone), and the recommendation the estimator ruled on, for the inquiry and per line, as it stood at `bid_decision_at`. A fourth field, `bid_decision_reset`, is set when a confirmation lapsed because re-scoring changed the recommendation, and it says what changed and when.